A mechanical engineer wants to see how a housing behaves at several wall thicknesses, but he worries that automated changes will damage the model he spent a week building.

In the Claude for Manufacturing plugin, the `design-space-explore` skill handles requests like "Try different wall thicknesses". It generates a batch of CAD variants directly in Autodesk Fusion by applying changed parameters to the model he already has open. According to the plugin's README, it never designs from scratch and never touches the base model.

The skill first checks whether the thing he wants to vary actually drives the geometry. If his wall thickness value controls nothing in the shape, it stops before generating anything. It needs a live CAD connection: Fusion on the desktop, or a CAD system connected through the plugin's `custom-connector` skill.